Standardizing customer feedback means that each analysis from Claude should carry the same fields. In the prompt, a short parenthesis after each field name states what the field may hold:

```text
output in JSON format with keys: "sentiment" (positive/negative/neutral), "key_issues" (list), and "action_items" (list of dicts with "team" and "task")
```

The parentheses supply either a set of values or a type. Pairing every key with such a note is a way to specify a JSON output format through prompting alone. For JSON that follows a schema, Anthropic recommends structured outputs unless more flexibility is needed.